# How to prepare Claude Cowork for warehouse questions

Claude Cowork needs two things to answer a business data question well: access to your systems, and files that describe your data model. These steps set up both.

**1. Open the connector settings.** In Cowork, go to Customize → Connectors. A connector lets Cowork work directly with one of your systems, and you control its permissions and access.

**2. Connect Databricks.** This connector lets Cowork read the semantic layer and run SQL against the lakehouse, so each answer arrives together with the query behind it.

**3. Add Snowflake if you need it.** The Snowflake connector is optional. It is useful for querying the warehouse directly when the answer isn't in the semantic model yet.

**4. Connect Microsoft 365.** With this connector, Cowork can pull the stakeholder's question out of Teams or email and write the answer back as a reply.

**5. Build a working folder.** Drag your schema export or dbt models, your metrics library and your data dictionary into one folder, then point Cowork at it. A folder for a question about EMEA margin could look like this:

```
Analytics / EMEA-margin-question
  finance-schema.sql
  metrics-library.md
  data-dictionary.xlsx
```

Cowork reads the data model from these files, so the SQL it writes refers to your real tables and metric names instead of invented ones. The folder also receives the output: Cowork saves the SQL, the result table and the answer memo back into it.